Suppose an agent hands several hundred files to a workflow run, and new threads stop appearing while the existing ones are still busy. Creation picks up again when a working thread finishes. That pattern comes from the cap on threads working at once in one Claude Managed Agents (beta) dynamic workflow run, which is 64 today. Avoid building logic that depends on that exact value: it is a server-side number that the API makes no promise about, and clients have no way to configure it.